**I set up the legal-clinic plugin at the start of term and our practices have shifted since. Am I stuck with my original answers?**

You aren't. The practice profile of Anthropic's `legal-clinic` plugin (Claude for Law School Clinics), the file holding your clinic's configuration, improves as you use the plugin. It lives here:

```
~/.claude/plugins/config/claude-for-legal/legal-clinic/CLAUDE.md
```

Skills tell you when an output relied on a default that you should tune. There are three ways to update the profile: re-run setup, edit the file directly, or tell a skill to record a new position. The path is version-independent, so your configuration survives plugin updates.